**Why would Claude need its own earlier reasoning returned? It already decided which tool to call.**

From Claude's side, the response isn't finished. A tool call comes partway through it, and when your tool result arrives Claude continues that same response, which requires the reasoning that led to the call. For that reason the Claude API expects the assistant message back whole, thinking blocks included, along with the tool result.

If your code sends the message unchanged, Claude continues from its reasoning. If your code drops all the thinking blocks, Claude loses that reasoning, and this holds even when no error is returned. A successful response therefore doesn't prove that the reasoning survived, so check what your code puts in `messages`.